# Reference designs and the Zener toolchain at Diode Computers

A chip needs supporting components before it will operate. A typical one might require up to a dozen ancillary parts, such as resistors, capacitors and inductors. To find out which parts a given chip needs, a designer relies on hundreds of pages of documentation, and well-structured information on how to wire the parts up can be sparse. Working out these components and connections is the job of building a reference design, an important task for electrical engineers.

Diode Computers, which designs and manufactures custom circuit boards with AI, treats board design as a software problem. Software engineers become more efficient with tools like Claude Code, and Diode applies the same techniques to help electrical engineers design boards that are ready to fab in hours.

Two tools that Diode develops and maintains are part of this approach. Zener is a domain-specific language for describing printed circuit board (PCB) schematics, and it is built on top of Starlark. The second tool, pcb, uses the Zener language to provide automations on top of KiCad.

According to an Anthropic article dated December 12, 2025, electrical engineers were already using Claude Code to auto-generate reference designs in Zener from unstructured documentation, with the designs reviewed afterward. Anthropic saw room for improvement, both in Claude's agentic performance at generating the designs and in its general understanding of this electrical engineering task. It attributed the gap to the novelty of the environment, which includes domain-specific tooling and requires deep subject matter expertise.